**`"allow"` in Auto mode and in Manual**

`"allow"` in a managed MCP server's `toolPolicy` doesn't exempt a tool from review in Auto mode. In the Claude tab of Claude Desktop on 3P (third-party deployments), a safety classifier still reviews Claude's calls to such a tool and can block them. The behavior differs in a task or scheduled run that Claude Desktop has switched to Manual, for example because the task's model doesn't support Auto mode. There `"allow"` still applies, and no classifier review takes place.